`defer_loading` is an optional boolean on a custom tool definition in the Claude beta Messages API. When it is `true`, the tool is not included in the initial system prompt. The tool is loaded only when tool search returns it via a `tool_reference`, so it stays unloaded until that happens.

```json
{
  "name": "lookup_order",
  "input_schema": {"type": "object"},
  "defer_loading": true
}
```